A student's stage of study determines which role they apply for in Anthropic's campus initiative. Someone completing a PhD or working as a postdoc would run Claude Science workshops. A master's student, whether in STEM or the humanities, would head Claude Campus Conversations. An undergraduate would lead a Claude Builder Club. These three tracks together make up the Claude campus program.